# Troubleshooting: users don't receive the MCP servers provided through `managedMcpServers`

**Symptom.** An administrator lists remote MCP servers under `managedMcpServers`, the Claude Code setting that gives every user a set of HTTP or SSE servers on top of the ones they add themselves, but the servers are missing for some or all users. The key requires Claude Code v2.1.259 or later, and earlier clients ignore it. On a supported version, work through these causes.

**1. The key sits in a place users can edit.** Claude Code honors `managedMcpServers` only in an admin source, such as server-managed settings or a managed settings file. A copy in a user, project, or local settings file is ignored, and so is one in the per-user Windows registry (HKCU). Move the key to an admin source.

**2. Several admin sources are in play.** By default Claude Code picks one admin source by rank and takes the provided servers from that source alone. Servers listed in the other sources appear only if the administrator merges the sources.

**3. The affected people work in the Claude Desktop app.** The key is not read in Cowork sessions, nor in the Code tab on a third-party deployment.

**4. Server-managed settings could not be confirmed.** This cause applies when the key is delivered through server-managed settings and the machine already has cached settings. Claude Code holds back the cached copy of `managedMcpServers` until the server confirms the settings for that session, and it waits for the confirmation before loading MCP servers. When the confirmation fails, the session carries on without the provided servers. Ask the user to run `/status`, which reports that the servers are withheld.